When a Claude Platform member finds that they can't create a key scoped to the whole organization, a key for the default workspace, or a service account key, the setting to check is their organization role. Permission for those three is decided at the organization level. Workspace roles such as Workspace Developer cover something else: creating personal keys and legacy workspace keys within a workspace, with the Claude Code workspace as an exception.